**Self-test: will this continue request go through?**

Each case involves a message thread, a Claude Messages API beta feature (header `message-threads-2026-08-12`) that stores a conversation so that a continue request sends only new messages and the previous response `id`. A thread that can't be continued returns 404 with the code `thread_not_found`.

**1. A client reads the `id` from `message_start` and sends the next turn while text is still streaming.**
It can get a 404. The `id` arrives early, but continuing from it should wait for `message_stop`.

**2. Service account A created the thread; service account B, in the same workspace, continues it.**
This returns `thread_not_found`. So does a different user, workspace or organization. With a workspace key (legacy), the same key must serve the whole thread.

**3. On Claude Platform on AWS, a job signs turn two under a different IAM role.**
The signing is wrong. Every request needs credentials for the IAM role or IAM user that created the thread.

**4. The create request had a `passthrough` user profile ID, and a bug drops it on turn three. Should the client replay?**
No. The request fails with `thread_not_found`, as it would if the ID were added or changed, but the remedy for a mistake is to restore the ID and retry. Replaying in a new create request can lose earlier thinking blocks.

**5. A user attaches the conversation's first image on turn four.**
The stored conversation may not take it, so `thread_not_found` is possible. Send the full conversation in a new create request.

**6. The previous response contains a `compaction` block.**
This is another cause of `thread_not_found`, as is a `compaction` block with a summary in the new messages.